One careless write is enough to spread a secret across many sessions in Claude Managed Agents. If an agent's saved notes include an access token, every session that later mounts those notes receives the token exactly as it was typed. The notes in question live in a memory store, the public beta feature for text that outlasts a session, and the rule for it is never to save credentials, keys or tokens there. The alternative is a vault credential of the `environment_variable` kind. For a leak that has already happened, the developer deletes the offending memory and also redacts the versions that captured it.